In a genealogy app, one helper function stamps a processing location onto every outgoing Claude call. The team now adds an agent that builds whole family trees over a long session, and the developer can't tell where the helper should hook in.

The setting is `inference_geo`, the data residency control for where model inference runs (`"us"` or `"global"`), and its placement differs by product.

With the Messages API, it goes on each `POST /v1/messages` request, which is what the helper does. A workspace default, `default_inference_geo` in the Claude Console, is the alternative.

With Claude Managed Agents, the developer pins `inference_geo` in the agent's model configuration, and that pin sets the geography serving model requests for sessions running the agent. A single session can override it at session creation. The helper stays with the Messages API calls, and the tree-building agent gets a pin.